# Decision Guide: How Much of claude-desktop-buddy Do You Need?

Anthropic offers a lightweight, opt-in BLE (Bluetooth Low Energy) API for the Claude desktop apps. In the README of anthropics/claude-desktop-buddy, it says the maker community's creativity around Claude impressed it, and that the API is meant to make fun little Claude-integrated hardware easier to build. How much of the repository a maker uses depends on the hardware.

**You have an M5StickC Plus.** Use the firmware as written. It is ESP32 code on the Arduino framework and relies on the M5StickCPlus library to drive the display, the buttons and the IMU (motion sensor). Install PlatformIO Core and flash it:

```bash
pio run -t upload
```

**Your stick was flashed with something earlier.** Clear it before uploading:

```bash
pio run -t erase && pio run -t upload
```

**Your stick already runs the buddy firmware and you want to wipe it.** No computer is required. On the device, follow hold A → settings → reset → factory reset → tap twice.

**You want the desk pet on a different board.** The firmware will not fit unchanged, since its drivers are tied to the M5StickCPlus library. Make a fork and swap the display, IMU and button drivers for ones that suit your own pin layout.

**You are designing your own device.** None of the repository's code is necessary. Read REFERENCE.md, which specifies the wire protocol spoken between the app and the hardware: the UUIDs of the Nordic UART Service, the JSON schemas and the folder push transport.